A developer whose agent runs long tool calls often needs to act before those calls finish: pass along a user's question, ask the agent for a status report, stop some of the work, or reconnect and pick the session up again. Claude Managed Agents supports all four tasks while scripts and tool calls remain open in a session with async tools. The feature is in beta, and its beta header is `managed-agents-2026-04-01`.